**Q: On my Pro account I told Claude to stop asking before sending Outlook mail. Why can't I at work?**

Free, Pro, Max, and Ultra users can choose Always allow, which lets Claude use a tool without asking. Team and Enterprise plans limit that choice for 11 Microsoft 365 connector tools: `outlook_send_mail`, `outlook_forward_mail`, `outlook_send_draft`, `outlook_create_event`, `outlook_update_event`, `outlook_delete_event`, `outlook_respond_to_event`, `outlook_set_vacation`, `teams_send_chat_message`, `teams_send_channel_message`, and `teams_reply_channel_message`.

There are two exceptions. Users can choose Always allow if an admin set that tool to Always allow on or after November 9, 2026, and the limit doesn't apply if the organization first added the connector after that date. Neither exception applies to organizations that have enabled HIPAA.